A logistics startup runs a route-planning agent with Claude Managed Agents on Claude Platform on AWS. A new engineer working through the setup checklist reaches the line "choose where stored data lives" and cannot find any control for it.

The setting she is looking for is workspace geo, which governs where data is stored at rest and where endpoint processing such as code execution occurs. On Claude Platform on AWS, workspace geo is not configurable. Managed Agents sessions on that platform run with workspace geo `"us"`, so she can write `"us"` on the checklist and move to the next item.

Where the model itself runs is a separate, independent setting called inference geo. The `inference_geo` parameter is available on Claude Platform on AWS for Claude 4.6 and later models, and in Managed Agents it is pinned in the agent's model configuration.